**Q: Do I have to write a Dockerfile for the sample server when testing MCP tunnels with Claude locally?**

No custom image is involved. The Docker Compose quickstart for MCP tunnels on Claude Platform (research preview) runs the sample Python MCP server on stock `python:3.13-slim`, as a service called `hello-mcp` under `services:`:

```yaml
  hello-mcp:
    image: python:3.13-slim
    working_dir: /app
    volumes:
      - ./hello_server.py:/app/hello_server.py:ro
    command: sh -c "pip install --quiet mcp && python hello_server.py"
    restart: unless-stopped
```

Your server script, `hello_server.py`, is mounted read-only into `/app`. The command installs the `mcp` package with pip and then launches the script. The policy `restart: unless-stopped` is set here and also on the two tunnel services, `mcp-proxy` and `cloudflared`.